The BLE API described in Anthropic's claude-desktop-buddy repository lets Claude for macOS and Windows connect Claude Cowork and Claude Code to maker devices over Bluetooth Low Energy. It is only available when the desktop apps are in developer mode, which is turned on at **Help → Troubleshooting → Enable Developer Mode**. Anthropic states that the API is intended for makers and developers and "isn't an officially supported product feature."